Dmitri, a platform engineer, is told to put a block on requests for one integration and to lift it next quarter. He types `.New(` out of habit, and his Go code doesn't compile.

In the Anthropic Go SDK, the beta resource `client.Beta.Organization.ConnectorRequestBlocks` has no `New` or `Update` method. A connector request block is written with `Set`, which takes a `directoryConnectorID`, sends POST /v1/organizations/connector_request_blocks/{directory_connector_id} and returns `*anthropic.BetaConnectorRequestBlock`. To lift it later, Dmitri calls `Delete`, which sends DELETE to the same path and returns `*anthropic.BetaDeletedConnectorRequestBlock`. Both take a `context.Context` first.

```go
var setBody anthropic.BetaOrganizationConnectorRequestBlockSetParams
block, err := client.Beta.Organization.ConnectorRequestBlocks.Set(ctx, directoryConnectorID, setBody)

// next quarter
var delBody anthropic.BetaOrganizationConnectorRequestBlockDeleteParams
deleted, err := client.Beta.Organization.ConnectorRequestBlocks.Delete(ctx, directoryConnectorID, delBody)
```